`/autocompact` followed by a value sets Claude Code's auto-compact window, the fill level at which a conversation is compacted, for the current model.

```text
/autocompact 500k
```

Claude Code writes the value to user settings under that model in `modelSettings` and applies it to the running session, so it holds now and in later sessions. A higher-priority settings scope, such as managed settings, may define its own window for that model or for all models. In that case the value is still saved, the session stays on that scope's window, and the command reports this.